**How many tools should stay loaded when tool search is on?**

*Got about 80 tools behind the Claude API's tool search tool. Our logs show a handful account for most calls. Treat them like the rest?*

Treat them differently. Pick the 3–5 tools you use most often and leave `defer_loading` off them, so their definitions are in context from the start and Claude can call them without searching. Mark the remainder with `defer_loading: true`, which keeps them out of context until a search discovers them:

```json
{
  "name": "my_tool",
  "description": "Full description here",
  "input_schema": { "type": "object" },
  "defer_loading": true
}
```

A non-deferred tool is also the place for a prompt caching breakpoint, since `cache_control` on a deferred tool returns a 400.